All the migration commands finished without errors, and the lead on a customer-survey analysis agent wants to lift the cluster's maintenance exclusion. The agent runs on self-hosted Claude Managed Agents on GKE and has just moved its sandboxes to Agent Sandbox `v1beta1`.

The migration needs checking first. If the team is also partway through upgrading self-hosted Managed Agents, it finishes starting the new release and runs that procedure's `helm upgrade` for any sandbox chart that it didn't switch or reinstall. Next, it confirms that a new session can run a command and that an older session can too. When either one fails, the dispatcher, which assigns sandbox pods to sessions, has the log to read:

```bash
kubectl -n cma logs deployment/cma-dispatcher
```

The maintenance exclusion comes off only when both sessions work and neither of the migration's version checks shows `v1alpha1`.